One factory function in a PHP travel-planning app builds every beta message and forwards the same optional settings whoever is speaking. After upgrading, the developer notices two of those settings missing from traveler and assistant turns, and an imported enum can't be found.

In the Claude API PHP SDK for API version `2026-10-21`, `clearAt` and `outputConfig` exist only on `BetaSystemMessageParam`, the beta class for system messages in `Anthropic\Beta\Messages`. `BetaMessageParam::with()` drops both values when the role is user or assistant, which explains the missing settings. The factory should set them only when it builds a system message.

The enum moved along with its field. `BetaMessageParam\ClearAt` is now `BetaSystemMessageParam\ClearAt`, so the import and every reference need the new name.